An accepted tool type is no proof that its features are active. A Claude API request can name `code_execution_20260521` or `code_execution_20260120` as its code execution version and still get only the Bash and file behavior of `code_execution_20250825`. Sandboxed code then cannot call the request's other tools (programmatic tool calling), and REPL state persistence, which rests on that ability, is missing as well. The model on which this happens is Claude Haiku 4.5 (`claude-haiku-4-5-20251001`).